**Old destination credentials linger if the API rejects your key**

Replacing an OpenTelemetry destination's credentials can fail on the Claude API when the Anthropic Terraform provider authenticates with an organization-scoped personal or service account key. Should the API refuse that key during the apply, the destination holds on to what it had before. As soon as the observability platform revokes those earlier credentials, exporting ends. For this change, and for changes to external keys or workspace members, configure the provider block with a credential that has `org:admin`.